**budget_tokens gives a 400 after a model upgrade**

*Moved from Opus 4.6 to Opus 4.7. Same Messages API body, `budget_tokens` inside `thinking`, now a 400. Bug?*

That is expected. The `budget_tokens` thinking parameter was removed on Claude Opus 4.7 and later, on Sonnet 5 and later, and on Fable and Mythos 5, 5.1 and 5.2. Any of those models answers with a 400 error if you send it. On Opus 4.6 and Sonnet 4.6 the parameter is only deprecated, which explains why the failure appeared when you upgraded.

Drop the budget and switch to adaptive thinking:

```json
"thinking": {"type": "adaptive"}
```

Adaptive thinking is also the recommended mode on Opus 4.6 and Sonnet 4.6, so code still targeting those models can make the same change.